Family-history researchers spend long sessions with a genealogy assistant, where a low-cost model writes up findings and repeatedly turns to a smarter model to decide which lead to follow. Its developer assumed that the smarter model's prompt is reused between those consultations automatically.

It is not. With the Claude API's advisor tool (beta, server-side), the advisor model's own prompt goes uncached unless the tool definition includes the `caching` field:

```json
{
  "type": "advisor_20260301",
  "name": "advisor",
  "model": "claude-opus-5-5",
  "caching": {"type": "ephemeral", "ttl": "5m"}
}
```

Once the field is set, each advisor call writes a cache entry at the chosen TTL (time to live, how long the entry lasts). Later calls in the same conversation then read the stable prefix, the unchanged opening part of the advisor's prompt. That suits this assistant, whose executor model (the request's top-level `model`) consults the advisor many times per session.